A city parks department books picnic shelters through an agent whose model traffic flows through a routing service that the city's developers run. A new Claude model is out, and a developer searches for a special procedure for models the server software predates.

The procedure is the ordinary one. On a self-hosted Claude Managed Agents server with `inference.provider` set to `gateway`, meaning model calls go to a model gateway that you run, every model is added to `model_map`. A model newer than the server's release goes there too, exactly as the older ones did. This differs from the `anthropic` and `bedrock` providers, where the server usually finds a newer model in the provider's model list.

The developer adds the model to `model_map` and restarts the servers. One default does depend on the model being newer: `system.message` events start off, so `system_message_supported` deserves a review before enabling them.